**Sending thinking blocks back to Claude Sonnet 5.6**

Thinking blocks, the thinking content in a response, come with a rule when you send them back to Claude Sonnet 5.6 through the Messages API: earlier turns, the system prompt, and the tools must stay unchanged. The rule is on the migration checklist for all starting models. For code leaving Claude Sonnet 5.5 or Claude Haiku 5.5, any migration step that alters the system prompt or tools should be applied in new conversations.